A developer moves an internal bug-fixing bot from Claude Sonnet 4.6 to Claude Sonnet 5 and keeps the prompt as it was. The logs look different afterward. The bot opens more files, runs the test command more often, and goes back to check its own edits before reporting that it is finished. The developer wonders whether a setting was changed by accident.

The pattern matches a default difference between the two models. Claude Sonnet 5 is more agentic than Claude Sonnet 4.6 out of the box. It is quicker to call the tools it has been given, and it more readily runs self-verification loops, meaning rounds in which it checks its own work. Someone comparing traces from both models on the Claude API should expect this extra tool activity from Claude Sonnet 5 without any prompt change.